Commercial greenhouses use an assistant that reads humidity sensors and opens vents through functions Claude can call. Its TypeScript code checks every argument by hand, runs the function, sends the result back, and repeats until Claude is done. A sibling service in Python duplicates the same plumbing.

Tool helpers, released in beta for Anthropic's Python and TypeScript SDKs on September 17, 2025, were built to simplify creating and executing tools. They brought two pieces. Type-safe input validation takes the place of the manual argument checks. A tool runner, which automated tool handling in conversations, takes the place of the hand-built call-and-return cycle.

Since the beta named both languages, the TypeScript and Python services could each adopt it. Details are in the tool helpers documentation in the `anthropic-sdk-python` and `anthropic-sdk-typescript` repositories on GitHub.